`Field` supplies the description of a parameter in a Python FastMCP prompt function, the function behind a pre-built prompt on an MCP (Model Context Protocol) server. Each parameter is an ordinary typed argument, and `Field(description=...)` is assigned to it. In this signature, `doc_id` is a string described as the id of the document to format:

```python
def format_document(
    doc_id: str = Field(description="Id of the document to format"),
) -> list[base.Message]:
```